`expires_in_seconds` accepts an integer between 3,600 and 7,776,000 as a form field on a Claude Files API upload. Those bounds equal 1 hour and 90 days. Including the field makes the file expire automatically, and the resulting moment is reported as the `expires_at` timestamp. The setting is available once, at upload time, so the expiration of a stored file can be neither lengthened nor shortened later.